**The `if` condition in a Claude Code GitHub Action job**

The job-level `if` condition shown here tests whether the comment body contains `@claude`, the default trigger phrase of the Claude Code GitHub Action:

```yaml
jobs:
  claude:
    if: contains(github.event.comment.body, '@claude')
    runs-on: ubuntu-latest
```

Its purpose is to keep runners from starting on comments that never mention Claude. It isn't the only filter, since the Action checks for the trigger phrase itself before it responds.